**Policy skill: prerequisites**

A policy skill is a Claude Code skill, a folder containing `SKILL.md`, that encodes an organizational rule. Writing one has no required prerequisites. A `CLAUDE.md` file helps, since it keeps the agent's working knowledge in the repo, but the skill does not depend on it. The thing a team does need is one policy that has a named owner and a written source of truth.